The developer behind an aquarium-care chatbot on Claude Sonnet 5.5 plans to hand declined questions to an Opus model automatically, by naming it as the backup in the request.

Claude Platform doesn't permit that pairing. Each model has a set of permitted fallback models, and Sonnet models fall back only to other Sonnet models. Claude Sonnet 5.5 permits just `claude-sonnet-5`. Claude Sonnet 5.6 permits two, `claude-sonnet-5-5` and `claude-sonnet-5`.

The restriction applies to entries in a `fallbacks` list and to retries that redeem fallback credit with a credit token. For the chatbot as it stands, the list can name `claude-sonnet-5`; after an upgrade to Sonnet 5.6, it could also name `claude-sonnet-5-5`. To reach an Opus model, the developer writes the retry in application code and sends no credit token, because a retry with no token can go to any model.